Homeowners upload their electricity bills to a solar quoting tool, which runs Claude on Amazon Bedrock. The developer's plan is to store each bill once and point Claude at it by an ID whenever a quote is revised.

That plan needs one change. On Amazon Bedrock, PDF support is available for all models through both the Messages API and Managed Agents, but only with base64 sources. A base64 source carries the encoded PDF inside the request itself, so a `file_id` reference is not an option there. In Python, she encodes the bill and builds the document block for a Messages API request:

```python
import base64

with open("document.pdf", "rb") as f:
    pdf_data = base64.standard_b64encode(f.read()).decode("utf-8")

document_block = {
    "type": "document",
    "source": {
        "type": "base64",
        "media_type": "application/pdf",
        "data": pdf_data,
    },
}
```

She places this block before the text block with her question about monthly usage.